**Can I drop the work secret on a shared volume so all my sandboxes can read it?**

Don't. The work-item secret (`ANTHROPIC_WORK_SECRET`) in Claude Managed Agents self-hosted sandboxes should reach exactly one place: the sandbox serving the session it was issued for. Keep it out of shared volumes, container images and logs.

Anthropic issues this secret per session on the work item your worker claims. It posts that session's events and reads and writes the memory stores attached to the session, so other sandboxes have no reason to hold it. If you run a sandbox per session, forward each session's secret into its own sandbox, and check that your logging doesn't record the value.